# Review comments on a team runbook for Claude Code

A teammate drafted these entries for Claude Code tool errors:

```text
1. "The search failed": nothing matched, move on.
2. Search bug reports: start a plain new session and describe the failure.
3. "The command was not started": clean up after the partial run.
4. "ENOSPC: no space left on device, open <path>.output": a bug in our script.
```

**Entry 1 is wrong.** The message begins `The search failed, so this is not a "no matches" result: matches may exist.` Claude's Grep or Glob search, which ripgrep carries out, failed before returning any result, so the existence of matches is unknown. On first appearance the user does nothing, because Claude is asked to run the search once more.

**Entry 2 omits the evidence.** When Claude says searches are failing, launch from the shell with the failing session's own flags plus `--debug-file claude-debug.log`, and send the same request. If the search fails again, find ripgrep's error line and attach it to the report:

```bash
grep -F 'rg error (signal=' claude-debug.log
```

**Entry 3 assumes a run that never happened.** Claude Code saves each Bash and PowerShell command's output to a file in its temporary directory. When the volume or the user's quota is full and that file can't be created, the command doesn't start at all.

**Entry 4 blames the wrong program.** Before v2.1.305, bare operating system text like this was all Claude Code returned for a command it couldn't start on a full disk. Merge it with entry 3 and note the version.